The effort setting governs the amount of thinking Claude Sonnet 5.5 does, which makes it the main lever for quality, latency, and cost as well. Its levels were recalibrated for this model. Choosing the same named level on Claude Sonnet 5 and on Claude Sonnet 5.5 does not produce the same amount of thinking. The recommended practice is a fresh sweep: run your own evals across the effort levels and choose from those results instead of reusing the Claude Sonnet 5 setting.